**Q: My teammate clicked to accept one of the review crew's suggested changes on my PR, then approved it. The crew wrote that fix, not her, so her approval counts, doesn't it?**

It does not. In Anthropic's pr-review-crew quickstart, the check `review-crew / people` never counts anyone who committed to the pull request, and accepting one of the crew's suggested changes is treated as committing. You never count either, as the person who opened it. An approval counts only when it comes from a person who meets three conditions: they have write access, they wrote none of the pull request's commits, and their latest review approves the current head. You need an approval from a teammate who has not committed to the pull request.